**I read that omitted multiagent settings are preserved on update. Does that hold for the call that changes the type, too?**

No, and that one call is where it bites. In Claude Managed Agents (beta), the update that moves an agent from `coordinator` to `multiagent_20261001` swaps out the entire `multiagent` block, and whatever you omit resets to its default. Without `subagents.predefined_agents`, the list comes back empty and the agent loses the subagents you had listed. Without `advisor`, the advisor model it consulted is disabled. Resend both in the migrating update. The keep-what's-stored behavior you read about starts only after the agent has the `multiagent_20261001` type, and covers later updates. Amazon Bedrock supports only `coordinator`.